**Compliance API** is the name of the Claude Console toggle that an organization admin can turn off after the Compliance API has been enabled. Two conditions apply: the organization is standalone, meaning it has no parent organization, and it does not have Enterprise Frontier Safeguards. Turning the toggle off carries a lasting cost. Any activity that isn't recorded while the Compliance API is off can't be recovered later.